The Claude API skill is an open-source Agent Skill that comes bundled with Claude Code. Agent Skills are packages of instructions and optional resources that Claude uses when they are relevant to a request. This bundling differs from the situation for Anthropic's pre-built document Skills (PowerPoint, Excel, Word, PDF), which Claude Code does not have.